**Questions from a team leaving Claude Sonnet 5.5 for Claude Opus 5.6**

These answers cover code that calls the Messages API and currently runs on Claude Sonnet 5.5.

*Our agent uses context editing. Does that add a step?*
Yes. Confirm that the agent saves its tool results. The same check applies from Claude Sonnet 5 and from Claude Opus 5.5, 5, 4.8, 4.7, 4.6, 4.5 and 4.1. Claude Sonnet 5.6 is the only starting model whose migration checklist leaves it out.

*Do we need a plan for refusals?*
Every starting model does. Plan for refusals from Claude Opus 5.6 and set up a fallback. Teams coming from Claude Sonnet 5.5 or Claude Sonnet 5.6 have a related task: replace any Sonnet model that they name as a fallback or as an advisor.

*Should we strip out beta headers?*
That item is not on your list. Removing beta headers that Claude Opus 5.6 doesn't need is a step for migrations from Claude Opus 4.7, 4.6, 4.5 and 4.1. It isn't listed for the Sonnet models, or for Claude Opus 4.8, Opus 5 or Opus 5.5.

*Can we pick one effort level and ship?*
Test several first, as every migration to Claude Opus 5.6 should. Coming from Claude Sonnet 5.5, you should also set the effort level explicitly.

*What about our output token limit?*
Revisit it, whichever model you start from. From Claude Sonnet 5.5, the checklist also asks you to handle thinking blocks in every response and to budget for their tokens.